An `http://` address rarely works as the `otlp_endpoint` of a custom OpenTelemetry collector for Claude for M365, the Claude add-ins for Excel, PowerPoint, Word, and Outlook. The add-in exports telemetry from each user's browser, and browsers block its requests to most `http://` addresses. The user's own machine, such as `localhost`, is a partial exception: some browsers let those requests through and others do not. The required format is a base URL that starts with `https://`.